**How to set a plugin marketplace's default to `available` with curl**

These steps use the Update Plugin Marketplace method of the Claude API's Plugins API, which is available to Claude Enterprise organizations only (not to Claude Platform (Claude Console) organizations or those with HIPAA readiness enabled).

1. **Get the credential.** The method accepts an Admin API key that has the `write:plugins` scope. Store it in the `ANTHROPIC_API_KEY` environment variable.

2. **Identify the marketplace.** The `marketplace_id` path parameter is a string that starts with `marketplace_`, such as `marketplace_01HxQ3v9KpZ2mTn8RwLc4Ys7`. Put your marketplace's ID in `MARKETPLACE_ID`.

3. **Choose the headers.** You may send `anthropic-beta: ce-plugins-2026-09-01`, but you do not have to. If you leave it out, the request must carry `anthropic-version`, as the command below does.

4. **Send the request.**

```bash
curl https://api.anthropic.com/v1/organizations/plugin_marketplaces/$MARKETPLACE_ID \
    -H 'Content-Type: application/json' \
    -H 'anthropic-version: 2026-10-21' \
    -H "Authorization: Bearer $ANTHROPIC_API_KEY" \
    -d '{
          "default_installation_preference": "available"
        }'
```

5. **Read the result.** A successful call returns HTTP 200 with a `BetaPluginMarketplace` object. An example of that object holds `id`, `created_at`, `default_installation_preference`, `last_sync_ended_at`, `last_sync_read_sha`, `name`, `owner` (`{"type": "organization"}`), `source` (`"directory"`), `sync_status` (`"success"`) and `type` (`"plugin_marketplace"`). Look at `default_installation_preference` to see the marketplace's default installation setting.